**A colleague told me that if a developer was warned their GPL software might destroy data, they become liable when it happens. Is that what the license says?**

The license text says the opposite. Section 16 (Limitation of Liability) of the GNU General Public License v3.0 excludes liability even if the holder or other party has been advised of the possibility of such damages. It protects any copyright holder and any other party who modifies and/or conveys the program as the license permits. The exclusion covers general, special, incidental or consequential damages arising from use of, or inability to use, the program, including lost data or data rendered inaccurate. There are two exceptions: liability required by applicable law, and liability agreed to in writing. THIRD_PARTY_NOTICES.md in the anthropics/skills repository reproduces this clause for FFmpeg 7.0.2.